Unpushed commits are one reason Claude Code refuses to delete a background session. The check concerns the session's worktree, the isolated git checkout where Claude edits files for that session. If you want those commits, push them first and delete the session afterward, either with `claude rm <id>` or by pressing `Ctrl+X` twice in agent view, the research-preview screen opened with `claude agents`. For any refusal that Claude Code ties to the worktree, the message it displays tells you what to do, so follow that message.